**I'm writing a client wrapper for Claude's beta Vaults API, and it looks like vaults and credentials support nearly the same actions. Is that a fair reading?**

That reading is correct. In the Claude API's beta Vaults API, vaults and the credentials inside them share six operations: create, list, retrieve, update, delete and archive. The vault versions sit under `/v1/vaults`, and the credential versions sit under `/v1/vaults/{vault_id}/credentials`. Credentials have one additional operation, which validates an MCP OAuth credential:

```
POST /v1/vaults/{vault_id}/credentials/{credential_id}/mcp_oauth_validate
```

A wrapper covering the whole API therefore needs six vault operations and seven credential operations, thirteen in all.